**`packages` update entry**

`packages` is the entry type that the Claude Compliance API's `environment_updated` activity uses when an environment's packages to install were changed. It records counts of distinct package specs across every package manager and never the specs. The fields are `previous_num_packages`, `current_num_packages`, `num_added_packages` and `num_removed_packages`. A version change counts as one removed and one added, as in this entry for a single version change:

```json
{
  "type": "packages",
  "previous_num_packages": 6,
  "current_num_packages": 6,
  "num_added_packages": 1,
  "num_removed_packages": 1
}
```